Error codes were added to the Claude API client SDKs on November 4, 2026. With them, each API error carries the API's error code, message, and details. Every error code has its own exception class, except in the Go SDK, where each code is a constant. Code can therefore handle one cause of an error without parsing the response body. To use error codes, update to the latest version of the SDK.